# Briefing: Reported Results of Moni at Lotte Homeshopping

**Subject.** Moni is the AI assistant of Lotte Homeshopping, a large Korean ecommerce company that Anthropic's case study calls one of Korea's top home shopping operators. Powered by Claude, Moni gives the company's product partners 24/7 support and streamlines quality assurance (QA), the review process that products pass through before launch.

**Scope of deployment.** The assistant went into service in October 2024 with fashion partners as its first audience. As of January 2025, Lotte Homeshopping had broadened it to more product categories, including home appliances and discretionary items.

**Headline figures.** Anthropic's case study reports two numbers:

- An average of 53 partner questions processed daily through Moni.
- A 30-40% reduction in partner inquiries to QA staff.

**Survey findings.** A survey of Lotte Homeshopping's partners found shorter product launch timelines and higher partner satisfaction after Moni was introduced. The respondents were fashion partners, the group for which Moni was first launched, so the finding applies to that group.

**Effect on staff.** According to the case study, the automation freed the QA team to concentrate on complex cases, while partners received accurate, consistent information without delays.

**Reading the numbers.** The 53-question figure is a daily average of what Moni handles. The 30-40% figure measures something different, namely the drop in inquiries that reach human QA staff.